**How long does Binder Gauntlet's final validation pass take?**

Typically well under an hour. That is the figure the Binder Gauntlet step catalogue, in Anthropic's anthropics/life-sciences repository, gives for step 6: a single GPU run of the held-out structure predictor (the one kept out of steps 3–5) over roughly thirty selected designs. Treat it as an order of magnitude only. The catalogue's timings assume a first run with candidates of 50–120 residues against a single domain, on one data-centre GPU with 40 GB of memory or more, and they vary with the tool, the build, the GPU and the lengths. It advises timing your own first small batch and planning from that measurement.